Dana heads procurement at a hospitality group and has ten minutes before a call with a vendor. She has a long review from the legal team in her inbox and needs the biggest problems, the points she might give up, and what to do afterward.

Three parts of the output from `/review-contract`, a skill in Anthropic's Legal Productivity Plugin, cover those needs. Key Findings lists the top 3-5 issues, with severity flags. Negotiation Strategy sets out the recommended approach, the priorities, and the concession candidates, meaning issues that improve the organization's position but can be conceded strategically. Next Steps lists specific actions to take.

Key Findings comes right after the summary block, while Negotiation Strategy and Next Steps are the last two sections, following the clause-by-clause analysis that Dana can return to later.